**I inherited a spreadsheet that divides character counts by 3.5 to size Claude prompts. Where did that number come from, and can I trust it?**

The 3.5 figure describes English text on Claude models that predate the newer tokenizer: on those, one token represents approximately 3.5 English characters. Two things limit it. The first is the model. Claude 4.7 and later models and Claude Mythos Preview use a newer tokenizer that turns the same text into approximately 30 percent more tokens, so the spreadsheet would tend to undercount there. The second is the language, since characters per token on Claude depend on the language as well as the model. For exact numbers, use token counting with your chosen model.